**Our client has always attached `context-1m-2025-08-07` to get the long context window. I assume we keep it on both the original call and the fallback credit retry so they match?**

If your Claude models already have a 1M-token context window, remove it from both. The `context-1m-2025-08-07` beta does nothing on models whose context window is 1M tokens, so it belongs on neither the request that might be refused nor the retry. Removing it from both sides matters because fallback credit (beta), which lets you retry a refused request on another model without paying to cache the conversation twice, expects the two requests to carry the same betas. This one isn't among the exemptions, so dropping it only on the retry would be a mismatch.